Dana is prototyping a tool that answers questions about long equipment manuals for field technicians. She needs to know which Claude models can take in a large manual, which respond faster, what each costs, and the exact string to put in her API request. Her notes so far come from scattered blog posts of unknown age.

The Models Overview page on Claude Platform answers these questions in one place. It gives current model IDs (the identifiers used to select a model), context windows (how much a model can take in), pricing and comparative latency for all Claude models. The address is:

```
https://platform.claude.com/docs/en/about-claude/models/overview.md
```

Because the URL ends in `.md`, fetching it with `curl` or a web fetch tool returns Markdown. Dana can compare candidates there and copy the model ID from the page instead of from her notes.